A help-desk product uses the Claude API to sort incoming tickets. It needs only a category and a short reason, yet responses run to several paragraphs, and those output tokens are billed.

Visible responses get shorter when the prompt specifies the exact output shape, ideally with an example. The developer could add this to the prompt:

```
Reply with exactly two lines: the category, then a one-sentence reason.

Example:
Category: billing
Reason: The customer was charged twice for one order.
```

Lowering `max_tokens`, the cap on response length, would not achieve this. The model never sees that cap, so the long answer would simply be cut off with `stop_reason: "max_tokens"`. A format written in the prompt is something the model reads and can follow. This technique addresses the visible text; the length of reasoning is controlled separately through the effort parameter.